Not every client can handle a dropped stream on the day that self-hosted Claude Managed Agents is upgraded from 0.16.0 or an older release. Later releases end an event stream after a 10-minute stretch with no events, and a client that doesn't reconnect and list past events may lose track of a turn that is still running. An operator can cover the interval until clients are fixed by giving `limits.event_stream_idle_timeout` a higher value.